Devon, a warehouse shift supervisor, built a simple 2D game over several weekends. It runs, but it looks like a rough draft. He wonders whether help exists for a game that is already started, or only for new ones, and he is also curious about attempting something in 3D later.

The Video Game Studio plugin in the Claude marketplace includes one item, a skill named `video-game-studio`. Its description says when to use it and begins: "Use when someone wants a game made or improved, 2D or 3D." The word "improved" covers Devon's existing project, and "made" together with "3D" covers his later plan. The same description ends with the claim "Makes it look finished," which speaks to his complaint about the rough appearance.

Devon can get the skill through the "Add to Claude" link on the plugin's page on claude.com.